**Q: What extra step does gap-surfacer take when a Slack notice cites a regulation or names a deadline?**

It adds a warning at the confirmation stage. Before any Slack send, the gap-surfacer skill in the regulatory-legal plugin of Anthropic's claude-for-legal repository has Claude preview the message and wait for the user's explicit yes. If the message contains any citations, deadlines or compliance conclusions, the skill also tells Claude to add this:

> "⚠️ The citations in this message are unverified — I'm not confirming they're current before sending. Do you want me to add a 'verify before acting' line?"

The user therefore hears that the citations haven't been confirmed as current and chooses whether the outgoing message should carry that line.